Each distinct resolved incident that Claude mines while setting up Anthropic's oncall-kit gets a single written entry, and the most recent comes first. Entries take one of three formats, named incident, investigation and GOTCHA, which are defined in `templates/lessons.md`, and a Status banner opens the file. The result is the team's initial `lessons.md`, produced in Phase 1 (Mine) under the instructions of the kit's `oncall-setup` skill.